A home-brewing app already has a plain Python function that looks up hop varieties. Its author wants Claude to call it without hand-writing a JSON schema or a request loop.

The tool runner in Anthropic's Python SDK, found under the beta namespace, fits. Import `beta_tool` from `anthropic` and decorate the function; the helper makes it a runnable tool and derives the input schema from its signature. Pass the decorated functions as `tools` to `client.beta.messages.tool_runner`, then call `.until_done()` for the final message.

```python
import json

import anthropic
from anthropic import beta_tool

client = anthropic.Anthropic()


@beta_tool
def find_hops(style: str) -> str:
    """List hop varieties suited to a beer style.

    Args:
        style: Beer style name.
    """
    return json.dumps({"hops": ["Saaz", "Hallertau"]})


final_message = client.beta.messages.tool_runner(
    model="claude-opus-5-6",
    max_tokens=1024,
    tools=[find_hops],
    messages=[{"role": "user", "content": "Which hops suit a pilsner?"}],
).until_done()

for block in final_message.content:
    if block.type == "text":
        print(block.text)
```

Error wrapping, result formatting and conversation management are handled internally.